The apply has finished without errors, and Omar, an IT administrator who looks after his company's Google sign-in settings, is asked what is left before people can log in. The deployment is the Claude Gateway Terraform module for Cloud Run from the anthropics/claude-code repository.

He starts by reading two values from Terraform:

```bash
terraform output service_url
terraform output oauth_redirect_uri
```

The first is the service's URL and the second is the OAuth redirect URI. Omar registers that redirect URI on the Google OAuth client. He then opens `../gateway.yaml`, the gateway's configuration file, and makes sure `public_url` matches the host. Since `public_url` is left at its placeholder for the first apply, he sets it to the `run.app` URL from `service_url`, or to a load balancer hostname if the team uses one, and re-applies.